# Deployment checklist for the thinking titles beta

Run through these checks before turning on thinking titles, the short status lines that the Claude Messages API streams while Claude reasons (`thinking.display` set to `"titles"` on a streamed request).

**1. Is the beta sent every time?** Each request needs `thinking-display-titles-2026-12-01`. A request that asks for `"titles"` without that header fails with a 400 error.

**2. Is the model recent enough?** Titles work on Claude 4 and later models, for example `claude-opus-5-6`, `claude-sonnet-4-6` and `claude-haiku-4-5-20251001`. Both adaptive thinking and extended thinking can produce them.

**3. Is the platform covered?** The feature has beta status on all of these:

- Claude API
- Amazon Bedrock, including the `bedrock-runtime` endpoint
- Claude Platform on AWS
- Claude Models on Google Cloud, both Anthropic managed and Google managed
- Microsoft Foundry

**4. Does traffic go through `bedrock-runtime`?** On that endpoint, Claude 4.6 and earlier models (Claude Opus 4.6, Claude Opus 4.5, Claude Sonnet 4.6 and Claude Haiku 4.5) might answer the beta header with a 400 error. When that happens, drop the header and choose a different display value.

**5. Is the organization HIPAA-enabled?** Titles fall outside HIPAA readiness. In a HIPAA-enabled organization, the header alone triggers a 400 error on any request that carries it. Leave the header off and set `display` to something other than `"titles"`.

**6. What about zero data retention?** Thinking titles are eligible for it, although restrictions apply to Covered Models. That eligibility is separate from item 5 and doesn't change the HIPAA result.